Omar is Global Administrator for a veterinary clinic chain and uses Claude himself. He wants colleagues to link their work accounts without each facing a permissions prompt. Because he has a Claude account, he can approve the Microsoft 365 connector from Claude:

1. He opens the Connectors directory (claude.ai/customize/connectors), selects **Microsoft 365**, and selects the button that connects his account, such as **Connect** or **Add**.
2. If asked which account to connect, he selects **Work or school account**, then signs in with his administrator account.
3. He reviews the permissions Microsoft lists, selects the checkbox that consents on behalf of the organization, and accepts.

Omar's account is now connected, and other people in the tenant (the chain's organization in Microsoft Entra) can connect without being asked to approve permissions. On Team and Enterprise plans, an Owner adds the connector before anyone connects.